**Q: Why bother making a separate GitLab account for Claude Tag? It seems like extra admin work.**

A dedicated service account gives you two things. The first is attribution: everything Claude does in GitLab is tied to a single identity that your organization controls. The second is independent control over access. You decide which groups and projects Claude can reach by granting that account membership, exactly as you would for a person joining the team. Because the account exists only for Claude, you can revoke it or change its scope at any time, and nobody else's GitLab access is affected.